Vaadin code sometimes contains a custom workaround for something that an official Vaadin API or component already covers. Finding those cases and reporting them, while leaving the code unedited, is the role of one skill in Vaadin Skills, a Claude marketplace plugin for Vaadin 25 applications. That skill is named `vaadin-usage-review`.